A new IT director at a game studio writes four wishes on a whiteboard for the studio's Claude Code rollout. Developers should sign in with their normal company account. Rules should be set once and hold for everyone. Different roles should get different access. Costs should be traceable to individual people.

Those four wishes match what Anthropic says the Claude apps gateway provides. Introduced on June 29, 2026 for Amazon Bedrock and Google Cloud, the gateway is a self-hosted control plane that gives an organization corporate SSO (single sign-on) login, centrally enforced policy, role-based access, and per-user cost attribution for Claude Code. It does this by authenticating developers against the company's identity provider, distributing and enforcing managed settings, and reporting per-user usage to a collector that the studio operates.